A report, manual or paper saved as a PDF can be given to Claude as input. Before building on that, a developer needs to know how Claude Platform handles such documents and which limits apply to them. The feature that covers this is PDF Support, and its capabilities, limits and examples are laid out at `https://platform.claude.com/docs/en/build-with-claude/pdf-support.md`.